**Q: I came across something called CoSens in the Claude marketplace. What is it for?**

CoSens is a plugin listed in the Claude marketplace, and its listing describes it as "CoSens Memory and RSI". According to that description, it has three uses: recalling and saving durable context, uploading documents, and reusing Recipes learned from completed work. "Recipes" is the listing's own term, and they come up again in the plugin's workflow skill, which reuses them before a task. The CoSens plugin is made up of a connector to rsi.cosens.ai, four skills (document, recall, remember and workflow) and five hooks.